`read_only` on a memory store blocks upload in a Claude Managed Agents self-hosted sandbox, but it does not block local modification. The worker keeps a working copy of the Anthropic-hosted store under `/mnt/memory/`, and the `bash` tool can still change that copy. Later tool calls in the same session then read the altered version, and they keep doing so until the store next changes that memory.